**Questions and Answers: Deal Multiples, Premiums and Implied Prices**

These answers follow the valuation reference of the initiating-coverage skill, found in the equity-research plugin of Anthropic's anthropics/financial-services repository.

**What value sits on top of a precedent transaction multiple?**
Precedent transactions analysis, which draws on prices paid in M&A deals, uses the same multiples as trading comps (the method based on similar public companies) but substitutes transaction value. LTM stands for Last Twelve Months, EV for enterprise value, EBIT for earnings before interest and taxes, and EBITDA for EBIT before depreciation and amortization.

```
Transaction Value = Equity Purchase Price + Assumed Debt - Cash Acquired

EV/Revenue (LTM) = Transaction Value / Target's LTM Revenue
EV/EBITDA (LTM) = Transaction Value / Target's LTM EBITDA
EV/EBIT (LTM) = Transaction Value / Target's LTM EBIT
```

**How is the control premium measured?**
Subtract the unaffected price from the offer price and divide the difference by the unaffected price. That baseline is the target's stock price 1-2 days before the deal is announced. Premiums typically fall between 20% and 40%.

**Which deal facts are needed, and where are they found?**
Required items are the dates of announcement and close, the price and whether it was paid in cash, stock or a mix, the target's financials at the time of the transaction, strategic rationale and synergies, and the control premium. They come from SEC filings (S-4, 8-K, proxy statements), press releases, investor presentations, and M&A databases like CapIQ, FactSet and Bloomberg.

**How does a trading multiple become a share price?**
A target metric such as Next Twelve Months (NTM) EBITDA is multiplied by the selected multiple, such as EV/EBITDA, to give implied enterprise value. Net debt is deducted to reach equity value, which is divided by shares outstanding.